**Q: How do I point the Python Agent SDK at a particular project folder? And do I have to convert my `Path` object to a string?**

Set the working directory with the `cwd` option of `ClaudeAgentOptions`. No conversion is necessary, because the Claude Agent SDK for Python accepts either a plain string or a `pathlib.Path` for this option.

```python
from pathlib import Path
from claude_agent_sdk import ClaudeAgentOptions

# As a string
options = ClaudeAgentOptions(cwd="/path/to/project")

# As a Path
options = ClaudeAgentOptions(cwd=Path("/path/to/project"))
```

Pick whichever form your code already has. Then pass the object along as you would for any other setting, either as `query(prompt=..., options=options)` or as `ClaudeSDKClient(options=options)` for an interactive conversation.